**I figure a plugin command can just run shell `test` to see whether its own scripts and config files are there. Is that a reasonable approach?**

It is, and the plugin-dev command-development skill for Claude Code demonstrates it. A plugin command can check for plugin resources with inline bash `test` commands, written with the !` syntax. The `build-env.md` example makes two such checks:

```markdown
Check build script exists: !`test -x ${CLAUDE_PLUGIN_ROOT}/scripts/build.sh && echo "EXISTS" || echo "MISSING"`

Verify configuration available: !`test -f ${CLAUDE_PLUGIN_ROOT}/config/$1.json && echo "FOUND" || echo "NOT_FOUND"`
```

The first uses `test -x` on the build script and echoes "EXISTS" or "MISSING". The second uses `test -f` on the configuration file named after the environment argument `$1` and echoes "FOUND" or "NOT_FOUND". `${CLAUDE_PLUGIN_ROOT}` supplies the portable path to the plugin's files in both lines.